**I thought async tools were behind a beta header. I also want server-side `fallbacks`. Which headers and which endpoint method do I need?**

Async tools on the Claude Messages API, which let you answer a slow tool call with `status: "running"` and send the result later, have no beta header of their own. They also work without the beta `create` call, so `client.messages.create` is enough when you use them alone.

The beta requirement comes from the other feature. Server-side `fallbacks` is a beta feature, so to combine it with async tools, call `client.beta.messages.create` and send the beta header for `fallbacks`. The same rule applies to any other beta feature that you pair with async tools: use the beta call plus that feature's header.